**The `external_storage` object**

An `external_storage` object is the Admin API response to registering a bucket for customer-owned storage in Enterprise Frontier Safeguards (beta). Its `id` starts with `estrg_` and is used in later setup steps. This example of a new registration shows `status.type` as `pending_configuration` and `setup_template_version` as `null`.

```json
{
  "type": "external_storage",
  "id": "estrg_01SDCCSbTxrXDpWc1phhtcfK",
  "display_name": "Claude retention",
  "provider_config": {
    "type": "aws",
    "account_id": "111122223333",
    "bucket_name": "acme-claude-retention",
    "region": "us-east-1"
  },
  "status": {
    "type": "pending_configuration"
  },
  "setup_template_version": null,
  "created_at": "2026-10-08T17:00:00Z",
  "updated_at": "2026-10-08T17:00:00Z"
}
```